With free space shrinking on its build box, a 3D-printing shop is about to prune Docker volumes to clear out old slicing jobs. The box runs self-hosted Claude Managed Agents on Docker Compose, and pruning can wipe files belonging to live sessions.

If the disk isn't full yet, remove session volumes this way:

1. Copy needed files from sessions that are finished or past the idle limit.
2. Archive the finished sessions from your API client.
3. Export a custom project name, if any, as `COMPOSE_PROJECT_NAME`.
4. In the directory containing `docker-compose.yml`, run:

```bash
docker compose exec sandbox cma-clean-workspaces now
```

The command removes the volumes of archived sessions and of those past the idle limit, and their files are deleted permanently. A disk that is already full needs the full-disk recovery steps instead.